A registered patent agent at a medical device company is triaging an adverse letter connected to a patent matter she is handling before the USPTO. She is not an attorney and wonders whether her written analysis is protected at all.

The `/ip-legal:cease-desist` skill in Anthropic's claude-for-legal ip-legal plugin marks the triage memo privileged in this case, under the federal patent agent-client privilege. It cites *In re Queen's University at Kingston*, 820 F.3d 1287 (Fed. Cir. 2016), on the ground that the matter is reasonably necessary and incident to the prosecution of patents before the USPTO. The block calls the privilege narrow: it does not extend to matters outside USPTO practice. It says not to forward the memo, attach it to an insurance tender without scrubbing, or share it with the counterparty, and it sends matter-specific privilege decisions to supervising counsel.